Ingrid's newsroom tool printed Claude's replies correctly for weeks. After a colleague added web lookups, it began crashing, because her code grabs the first item of the reply and assumes it holds words.

In the beta Claude Messages API (`POST /v1/messages`), the response's `content` field is an array of content blocks, and each block's `type` determines its shape. A simple reply looks like this:

```json
[{"type": "text", "text": "Hi, I'm Claude."}]
```

Text is only one kind. The array can also contain thinking blocks, redacted thinking blocks, `tool_use` blocks, `server_tool_use` blocks and `web_search_tool_result` blocks, among others. A `tool_use` block, for instance, has `id`, `name` and `input` instead of `text`. Ingrid's fix is to loop over `content`, check `type` on each block, and read `text` only where `type` is `"text"`.